An AWS account with Amazon Bedrock model access enabled is the required starting point for Claude in Amazon Bedrock, which serves the Messages API on the `bedrock-mantle` endpoint. Access has to be enabled for the specific Claude models that you intend to use, and the setting is found in the AWS console. The other item on the prerequisite list, an installed and configured AWS CLI, is optional and is there for credential management.